`query_cache` is a dictionary on the Python `VectorDB` class in the Claude Cookbook guide to retrieval augmented generation (RAG), published July 2, 2024. It maps each query to its embedding, so a repeated query is not embedded again. The cache is pickled together with the chunk embeddings and metadata to `./data/{name}/vector_db.pkl`. `load_data` makes use of saved work too: it returns early when data is already in memory and reads the pickle file when one exists.

```python
if query in self.query_cache:
    query_embedding = self.query_cache[query]
else:
    query_embedding = self.client.embed([query], model="voyage-2").embeddings[0]
    self.query_cache[query] = query_embedding
```